**Four situations that call for ranking large jobs**

A cost keeps climbing and you want one of your biggest bills reduced. Revenue is slipping through unbilled work or departing customers. A goal looks unreachable, and you'd like to see what Claude could build and its timeline against a human team's. You have an idea, perhaps with no repository, and want its worth and rank among other jobs. On work or personal projects, the Claude Code command for each is `/big-bets`, a public beta on some plans that is unavailable with the HIPAA configuration.